Kenji wants his translation-glossary plugin managed in the directory's developer portal. He had submitted it through the earlier Claude Console form, and under **Plugin submissions** in the Console there is no **Withdraw** button for it. As a workaround, he started a fresh entry in the portal and saved it as a draft.

For a Console submission with no **Withdraw** button, starting a new submission is the wrong route. Kenji should email `directory@anthropic.com` and ask to have the existing submission moved to the developer portal at claude.ai/directory/manage. Order matters in his case: a draft already saved in the portal for the same repository and folder has to be deleted first. So he deletes the draft and then sends the email.